No payment method has to be added to Claude Platform before certain Claude subscribers can build and run applications and agents of their own on the Claude API. The usage is funded by a monthly allowance that comes with the subscription and is unlocked by linking the plan to an organization in the Claude Console. This allowance is the set of API credits included with Max, Ultra, and Team plans, and discounted Team plans qualify for it too. It works only with the Claude API and not through a cloud platform.